**Our report writer has a "keep going" button that resends the partial text as the last assistant message. Since leaving Sonnet 4.5 it fails. How do we rebuild it?**

Turn the continuation into a user message. Claude Sonnet 5.6 treats a trailing assistant message as prefill and answers with a 400 error, because the conversation has to end on a user turn. Have the button quote the interrupted text and ask the model to carry on, with wording such as:

```text
Your previous response was interrupted and ended with `[previous_response]`. Continue from where you left off.
```

Replace `[previous_response]` with the text that you already received. The same rewrite is needed for continuation code that comes from Claude Sonnet 4 or Claude Haiku 4.5.